Unix-socket connections from sandboxed commands are blocked by default in Claude Code. Linux and WSL2 enforce this with a seccomp filter, while macOS makes exceptions for paths named in `allowUnixSockets`. Lifting the block completely also exposes the Docker socket, and through it a command may gain control of the host. The switch for this is the Boolean `sandbox.network.allowAllUnixSockets`, which starts as `false` and opens every Unix socket when changed to `true`.